**I assumed data-context-extractor puts everything into one big SKILL.md. Is that how the output looks?**

No. In the example output of the `data-context-extractor` skill, from the `data` plugin in Anthropic's anthropics/knowledge-work-plugins repository, the generated skill has a main `SKILL.md` plus separate reference files, one per domain. For the fictional company ShopCo these are `references/orders.md`, `references/customers.md` and `references/products.md`.

A Knowledge Base Navigation table inside `SKILL.md` links to them. Its three columns are Domain, Reference File and Use For:

```markdown
| Domain | Reference File | Use For |
|---|---|---|
| Orders | `references/orders.md` | Order tables, GMV/NMV calculations |
| Customers | `references/customers.md` | User/customer entities, LTV, cohorts |
| Products | `references/products.md` | Catalog, inventory, categories |
```

GMV, NMV and LTV stand for Gross Merchandise Value, Net Merchandise Value and Lifetime Value.